Answers in the form of a quiz, a chart, or another card became an option in third-party (3P) deployments of Claude Desktop on 2026-12-29, with v20.10192.0. Pictures were included only where Brave powered web search, and `imgs.search.brave.com` had to be allowed. The cards did not appear in OpenTelemetry data. This feature, named Interactive content, stayed off until an administrator enabled `mcpAppWidgetsEnabled`, and connectors' own widgets appeared regardless of that choice.